**Q: I'm new to macro data and I never know what the series are called. A colleague told me that with Macrobond Assist in Claude I can just say what I'm looking into in ordinary words. Is that right?**

Yes, that matches how the Claude marketplace listing for Macrobond Assist describes it. You describe what you want to investigate in plain language, and according to the listing, Macrobond Assist then does three things. It finds the relevant data, it shows you where that data comes from, and it charts the data. The listing gives a reason for the chart: it lets you "check it is the right data before you use it." That check is yours to make before you use the data in your analysis.